The `hiring-review` skill in Anthropic's employment-legal plugin (claude-for-legal repository) tells Claude to tag each citation with its origin. Citations from a legal research connector get `[Westlaw]`, `[CourtListener]` or the MCP tool name. Web-search citations get `[web search — verify]`, those recalled from training data get `[model knowledge — verify]`, and those supplied by the user get `[user provided]`. The skill warns that `verify` citations carry higher fabrication risk and should be checked first, and that tags are never to be stripped or collapsed.